A bicycle retailer's stock assistant in Claude Enterprise talks to warehouse tools through an MCP tunnel. An operator is moving a Docker Compose host to a new connect token, the credential that the tunnel client reads at startup, and the log check on the newly started client prints `at capacity`.

On Docker Compose, the switch briefly runs a second tunnel client beside the old one, so the tunnel must be below its tunnel client limit. The check leaves the old client running when it sees `at capacity`. In the same shell, where `NEW` holds the second client's container ID, the operator reads the cause and removes that client:

```bash
docker logs "$NEW"
docker rm -f "$NEW"
```

He then follows the procedure "The tunnel is at capacity", storing the old token in `data/connect-token` again if the fix has to wait. The retry starts at **Store the new token**.